**Q: My understanding is that an MCP server is always a separate program that you launch on your own machine. My Claude Agent SDK app needs one that's hosted remotely, so am I stuck?**

You're not stuck, because a local process is only one of three options. Model Context Protocol (MCP) servers, which give an agent external tools and data sources, can work with the Claude Agent SDK in any of these ways:

- **As a local process**, started from a `command` and `args` entry.
- **Over HTTP**, reached with `type: "http"` and a `url`. This fits your hosted server.
- **Inside your SDK application**, executing directly in-process as an SDK server.

The Claude Code documentation server at `https://code.claude.com/docs/mcp` is an example of one that the SDK reaches over HTTP.